Before approving a pull request, a reviewer on a meal-kit demand forecaster asks where the reasoning control goes now. The old Python SDK call to Claude Sonnet 4.6 used `max_tokens=16000` with `thinking={"type": "enabled", "budget_tokens": 10000}`, and the author tried to put the replacement in the same dictionary.

On Claude Sonnet 5.6, a budget returns a 400 error. The `thinking` argument becomes adaptive, meaning that the model decides how much to think, and effort moves to a separate argument, `output_config`:

```python
client.messages.create(
    model="claude-sonnet-5-6",
    max_tokens=16000,
    thinking={"type": "adaptive"},
    output_config={"effort": "medium"},
    messages=[{"role": "user", "content": "..."}],
)
```

Here `max_tokens` stays at 16000. The value `"medium"` is a starting point and isn't a conversion of 10000; `"max"`, `"xhigh"`, `"high"` and `"low"` are also valid, and two or three levels should be tested.